A follow-up such as "How are they funded?" only makes sense if the agent remembers the earlier question, "What are the top AI startups?". Sent as a separate stateless call, the follow-up arrives with no indication of which companies "they" refers to. The same gap undermines refining first results step by step, investigating across multiple turns, and analysis complex enough to need lasting context. For these jobs, avoid the `query()` function of the Claude Agent SDK for Python.